"It's a GET request, so why is it refused?" A developer at a weather-modeling firm had a monitoring script that read job statistics happily, then failed once she added a call to poll for work. The script's role on Claude Platform on AWS, where AWS IAM actions authorize API routes, held only `aws-external-anthropic:GetEnvironment`.

That action covers four read routes for an environment and its work items:

```text
GET /v1/environments/{id}
GET /v1/environments/{id}/work
GET /v1/environments/{id}/work/{work_id}
GET /v1/environments/{id}/work/stats
```

`GET /v1/environments/{id}/work/poll` is not among them. Despite its HTTP method, polling maps to `ProcessEnvironmentWork`, the action meant only for principals that run self-hosted environment workers. A monitoring script is not a worker, so her fix is to drop the poll call and read `/work`, `/work/{work_id}` or `/work/stats` under `GetEnvironment`.